**Q: My understanding is that `role` on a user returned by `anthropic_organization_users` is a string from a fixed set of nine values. Correct?**

Correct. In the Anthropic Terraform provider (public beta), every entry in the `items` list of the `anthropic_organization_users` data source has a read-only String attribute `role`, which holds the user's organization role. Its nine available values are "admin", "billing", "claude_code_user", "developer", "managed", "membership_admin", "owner", "primary_owner" and "user".

Keep this output attribute separate from the optional `roles` argument, which filters the results. That filter accepts five of the nine values for Console and API organizations and a different set of five for Claude Enterprise organizations, with `user` accepted by both.